**Q: My script never saved the session ID, but I do have the `.jsonl` file for that Claude Code session. Can I still continue the conversation?**

Yes. The `--resume` flag in Claude Code takes either a session ID or the absolute path to a session's `.jsonl` transcript file. When you give it a path, Claude Code continues the conversation stored in that file.

```bash
claude -p "Continue that review" --resume /absolute/path/to/session.jsonl
```

Replace the placeholder with the real location of your transcript file, written as an absolute path. The `-p` flag runs the prompt non-interactively. For future runs, you can also capture the ID up front by adding `--output-format json` to the first call and reading the `session_id` field, then passing that value to `--resume`.